**Q: New to this. How do I tell my Python agent in the Claude Agent SDK to launch an MCP server on my machine?**

Describe the server as a dictionary, then hand it to the options. For a local MCP (Model Context Protocol) server, the dictionary maps a server name to a `command` and its `args`. Here is the Git server, started with `uv`:

```python
from claude_agent_sdk import ClaudeAgentOptions

git_mcp = {
    "git": {
        "command": "uv",
        "args": ["run", "python", "-m", "mcp_server_git", "--repository", git_repo_root],
    }
}

options = ClaudeAgentOptions(
    model="claude-opus-5-5",
    mcp_servers=git_mcp,
    allowed_tools=["mcp__git"],
)
```

The dictionary goes into `ClaudeAgentOptions` through the `mcp_servers` parameter. `git_repo_root` must hold a valid Git repository path, since `mcp_server_git` requires one. The key `"git"` is the server name, which shows up in tool names such as `mcp__git__git_log`.